"Server-side" in context editing means that the Claude API does the clearing. Its two strategies, tool result clearing (`clear_tool_uses_20250919`) and thinking block clearing (`clear_thinking_20251015`), are applied before the prompt reaches Claude. They remove specific content from the conversation history rather than replacing the history with a summary. Configuration is per strategy, so each can be set up independently of the other. Context editing is in beta and needs the `context-management-2025-06-27` header.